Tomás writes the internal handbook at a software consultancy. He needs a table showing each token-exchange rule, what it is called, what it is for, and whose tokens it trusts.

Every item returned by the `anthropic_federation_rules` data source of the Anthropic Terraform provider (public beta) carries these details. `id` is the tagged ID of the federation rule, `name` is a slug identifier chosen by an admin, and `description` is optional free text. `issuer_id` is the tagged ID of the issuer whose tokens the rule accepts, while `issuer_name` is that issuer's display name at read time.

```hcl
data "anthropic_federation_rules" "all" {}

output "handbook_rows" {
  value = [for r in data.anthropic_federation_rules.all.items : {
    id          = r.id
    name        = r.name
    description = r.description
    issuer_id   = r.issuer_id
    issuer_name = r.issuer_name
  }]
}
```

Since `description` is optional, some rows may lack one.